**The UUID on a federated tunnel's input list**

With the tunnel ID and domain already noted, two more values remain before you deploy an MCP tunnel (research preview on Claude Platform) using programmatic access. One identifies the federation rule you selected during creation. The other is a UUID that you copy from `platform.claude.com/settings/organization` in the Claude Console, and it is your organization ID.